**Briefing: Garner Health's advice on rolling out Claude Code's auto mode**

*Background.* Garner Health, a healthcare technology company, rolled out Claude Code to all 550 employees across every function. Evan Magnussen, its platform engineering manager, described the company's use of auto mode in an Anthropic article published on August 7, 2026. Auto mode is the Claude Code setting in which a classifier, rather than a human clicking through prompts, evaluates each action and blocks potentially harmful ones.

*The recommendation.* Magnussen tells other enterprises to lean in and to build the right controls, so that engineers are empowered and deployment stays safe.

*The warning.* He sees real risk in unmonitored, improvised workflows. "If we were to say, everyone go build your own workflows, and we have no telemetry, that would be very dangerous," he said.

*The basis for confidence.* Two things account for Garner's position, in his words: "Because we have the telemetry, because we've built out workflows that are relatively standard, we have much more confidence."

*What standard workflows look like at Garner.* The engineering organization shares a single software development lifecycle, and it is packaged for Claude Code as a plugin of standardized skills.

*Room for differences between teams.* Standardization at Garner sits alongside local tuning. The teams that handle core intellectual property were the ones most doubtful about skipping permissions in the period before auto mode. Those teams learned to adjust the prompts injected into the classifier, making it more permissive or less permissive to suit what they work on.